**Phase 4 of mcp-builder: Create Evaluations**

Phase 4, Create Evaluations, is the last phase of Anthropic's mcp-builder skill in the anthropics/skills GitHub repository. It follows implementation of the MCP (Model Context Protocol) server and tests whether LLMs can effectively use that server to answer realistic, complex questions. There are four steps:

1. Tool inspection: list the available tools and understand their capabilities.
2. Content exploration: explore available data with read-only operations.
3. Question generation: create 10 complex, realistic questions.
4. Answer verification: solve each question oneself to verify the answers.